An interactive Claude Code session launched from within another session, for example in a terminal window Claude opened, stays out of the session picker in terminals you opened yourself. `claude --continue` passes over it in those terminals as well. Unless it was never saved, in which case it can't be resumed, you can get it back by reading its ID from its transcript file name and running this command:

```
claude --resume <session-id>
```